**Worked example: a CLAUDE.md verification block**

Anthropic's AI-native SDLC playbook, written by Louis Claxton and dated August 21, 2026, includes a play for giving Claude a feedback loop, meaning a way to check its own work before an engineer sees it. The instructions live in CLAUDE.md, and the playbook's sample reads:

```
## Verifying your work

- Build: make build (must finish with "Build succeeded")
- Test: make test (all green; never skip or delete a failing test)
- Lint: make lint (zero warnings)

Run all three before reporting any task complete, and paste the output.
If a test fails, fix the code, not the test.
```

Each command is paired with a pass condition, and the last two lines define when a task counts as finished.

The play enforces two controls: verification must happen before a task is reported done, and the agent is blocked from editing test files during a fix. Where the organization wants these guaranteed, both are implemented as hooks.

The pasted output is the evidence. It may be the literal result of `make test`, a build log or a screenshot diff that Claude ran, so it originates in the toolchain. Copies sit in the session transcript, which the OpenTelemetry export forwards to the organization's observability stack, and in the pull request's check run. With that evidence attached, the code owner who approves the PR can concentrate on intent and risk.

To see whether the play works, the playbook tracks first-pass CI success rate for agent-written changes as the leading indicator. The lagging indicators are review time per PR, taken from PR metadata, and change failure rate from an incident tracker. Review time should fall once tests catch what reviewers used to catch.